**Q: If I ask for a test plan with Anthropic's Engineering plugin installed, what is supposed to be in it?**

The plugin's testing-strategy skill instructs Claude to produce a test plan with four parts: what to test, the test type for each area, coverage targets and example test cases. Test types in this skill include unit, integration and end-to-end tests, among others. Coverage targets are goals for how much the tests should cover.

One further instruction accompanies the plan: "Identify gaps in existing coverage." The expected output therefore also points out what the current tests miss. These instructions appear in `engineering/skills/testing-strategy/SKILL.md` in Anthropic's GitHub repository anthropics/knowledge-work-plugins.